**The Descope plugin for Claude has a "Verified" label. I take that to mean Anthropic confirmed who the developer is. Correct?**

Yes. In the Claude marketplace, the Descope plugin shows Verified as its developer tier, and the listing explains the label this way: "Verified plugins come from developers whose identity Anthropic has verified." The statement is about the identity of the developer behind the plugin. So the Descope plugin, a collection of Descope authentication skills filed under Engineering, APIs and Code, comes from a developer whose identity Anthropic has checked.